**Q: Our LLM gateway has worked fine with Claude Code since we deployed it. Can I treat it as set-and-forget?**

No. The tradeoff of running an LLM gateway between Claude Code and your provider is that it becomes infrastructure your organization operates. Claude Code adds capabilities with each release, and a gateway that doesn't forward them breaks the corresponding features. A gateway that handles today's traffic can therefore leave a newer feature broken after developers move to a later Claude Code release.

Keep the gateway product updated as Claude Code evolves. Anthropic doesn't maintain third-party gateway products, so that upkeep won't come from Anthropic. Claude Code's gateway compatibility guide covers what a gateway needs to forward.